A travel agency's web developer notices that her agent panel sits blank after loading, until something about the engagement changes. She has wired up event listeners and nothing else, so the app never asks where things stand at launch.

An async `hydrate()` function handles this in the Zoom Contact Center web example from the Zoom plugin, a partner-built Claude plugin in anthropics/knowledge-work-plugins. The example calls it once at startup:

```javascript
async function hydrate() {
  const [ctx, status] = await Promise.all([
    zoomSdk.callZoomApi("getEngagementContext"),
    zoomSdk.callZoomApi("getEngagementStatus"),
  ]);
  currentEngagementId = ctx?.engagementContext?.engagementId || "";
  if (currentEngagementId) ensureState(currentEngagementId);
  render(currentEngagementId, status?.engagementStatus?.state);
}

hydrate();
```

`Promise.all` runs both requests in parallel. The function then stores the current engagement ID, calls `ensureState` (the helper that creates a default state entry when none exists) only if an ID came back, and renders with the engagement's status. Her panel gets content without waiting for an event.